Hiro inherited a reporting tool at a logistics company that was written years ago against older Zoom Phone call records. He needs to move it to the current way of identifying calls, but finance still pulls reports on calls from past years, so those older entries can't stop working.

The call history modernization scenario in the Zoom Phone skill of the Zoom plugin for Claude matches his problem. It migrates from legacy call log fields to call history/call element IDs, and it does so while maintaining backward compatibility for old records. Both halves matter to Hiro: the tool moves to the call history and call element identifiers, and records stored under the legacy fields remain usable. This partner-built plugin is part of Anthropic's knowledge-work-plugins GitHub repository.